A brand protection manager at a coffee roaster has two problems on the same morning. A competitor is selling bags under a confusingly similar name, and a different company has mailed a letter demanding that the roaster drop one of its blend names. She wants help with both.

The cease-desist skill in the IP Counsel plugin (ip-legal), part of Anthropic's GitHub repository anthropics/claude-for-legal, covers each side with its own mode. A cease-and-desist (C&D) letter asserts a legal right and demands that someone stop doing something. Send mode drafts such a letter, calibrated to her enforcement posture as recorded in the plugin's practice profile. Receive mode triages an incoming letter into a structured options memo with a recommendation.

```
/ip-legal:cease-desist --send
/ip-legal:cease-desist --receive
```

The plugin's outputs are drafts for attorney review, not legal conclusions.